A freelance podcast producer named Devon tells clients that an episode is "a lot of work," but he cannot say where the cost goes. The Claude Academy course AI Fluency for Creative Work has a vocabulary for this problem in its Production Lens, a way of analyzing creative work. One of the lens's two components is Production Constraints, meaning the baseline costs of making creative work. There are three of them: Time, Effort and Resources. Devon can take a single episode and sort its costs under those three headings instead of lumping them together. With that breakdown written down, he has a baseline for the lens's other component, Technological Complexity, which looks at how technology, such as an AI tool, acts on each constraint.